The summary-plus-instruction pattern sends the Claude API one `user` message holding a summary your code wrote and the next instruction, with no other history. Such a request contains no earlier thinking blocks, so the prefix check of preserved thinking (which tests returned thinking against its conversation) has nothing to reject. Thinking that Claude Fable 5.1 or another preserved-thinking model produces from that point on is valid.

```python
messages = [{"role": "user", "content": f"{my_summary}\n\n{next_instruction}"}]
```